**SEP-2106: new server, old client**

SEP-2106, the Final Model Context Protocol (MCP) proposal created 2026-01-06, makes one pairing only conditionally compatible. A new (post-SEP) server works with an old (pre-SEP) client only when it returns object-typed `structuredContent`, the structured JSON part of a tool result. An old client may reject an array or a primitive in that field. It may also fail to validate an `inputSchema`, the schema for a tool's arguments, that contains keywords beyond `type`, `properties` and `required`, such as the composition keywords `oneOf` or `anyOf`.